**`cache_creation_input_tokens` is higher than I expected on my Claude API responses. Is there a finer breakdown?**

There is. `cache_creation_input_tokens` counts the tokens written to the prompt cache on a request, and `usage.cache_creation` splits that total by TTL, meaning the lifetime of the cache entry. It has two fields:

- `ephemeral_5m_input_tokens` counts writes to 5-minute entries.
- `ephemeral_1h_input_tokens` counts writes to 1-hour entries.

The split helps explain writes you didn't plan. One known cause of extra 5-minute writes is server tools such as web search. When a request already uses caching, they automatically add a 5-minute write after their tool results, which is expected behavior.